Some M&A users finish the setup interview of Anthropic's corporate-legal plugin (claude-for-legal repository) without having uploaded either a diligence request list or an earlier issues memo. For them, Claude closes the M&A module with this offer: "Want me to draft a starter diligence request list and issues-memo skeleton in your format? I'll base them on what you told me about materiality and category structure. You can edit and reuse on the next deal." The instruction comes from the plugin's cold-start-interview skill.